# Pull request: "Continue writing" button for the novel editor

**Summary.** Writers can close the editor while Claude Sonnet 5.6 drafts a long chapter and pick the draft up afterwards. The change relies on Resumable Messages, a beta Messages API feature (header `resumption-2026-10-08`) in which a paused turn returns a resumption token for a later request.

**What changed**

- *Earlier pauses.* Our hosting can't keep a request open for 60 minutes, so we shortened the server timeout. The turn now pauses sooner.
- *Saved state.* At each pause we write five things: the request, all complete blocks so far, the most recent `container` ID when there is one, the last token, and any incomplete text. The text is a fallback in case we must carry on with no token.
- *Button lifetime.* A token expires after 24 hours, so the button stops offering a token resume past that point.
- *Rendering.* When the writer clicks, the new stream restarts the unfinished block from its first delta and tags the repeated part `replayed: true`. The view hides what it displayed before. The block builder ignores the tag and consumes all deltas.
- *Empty results.* If the last response stops partway through a block, that block isn't in `content`, which may then be empty. The editor no longer treats this as a blank answer. It shows the partial text from `incomplete_content` or from the block's stream events, except when the stop is a `refusal`.

**For reviewers.** Please confirm that the hide-replayed logic lives only in the view layer, and that no `incomplete_content` item is ever sent back in `messages`.